**Default speed and billing of a server-side fallback attempt**

Server-side fallback, the Claude API's own retry of a refused request on another model, chooses a speed for each attempt whose entry sets none. The attempt runs fast, and is billed at fast speed, when the request has `speed: "fast"` and you have fast mode on the fallback model. If either condition is missing, it runs at standard speed. Standard speed also applies when that model's fast mode rate limit is reached. An entry's own `speed` overrides all of this.